After ruling out building everything by hand, a ski resort's developer has two candidates left for an agent that assembles the morning snow report. On her comparison sheet they look like twins, since neither requires her to write the code that steps the agent through its task or carries out its tool calls.

The Claude Agent SDK and Claude Managed Agents do share that much: both spare the developer from writing the agent loop and tool execution. They differ in who runs things. The Agent SDK provides the loop and tool execution in a process the developer operates. With Managed Agents, Anthropic hosts the loop, tool execution and the runtime.

One question breaks the tie. If the resort wants to operate the process itself, she picks the Claude Agent SDK. If it wants Anthropic to host the agent, she picks Claude Managed Agents.